**How to find the Steerability lessons in Claude Academy's "AI Capabilities and Limitations" course**

A learner who wants the material on steerability can locate it from the course outline.

1. Open the course "AI Capabilities and Limitations" on Claude Academy and look at the list of sections.
2. Move past the first three core topics, which are Next Token Prediction, Knowledge and Working Memory. Steerability is the fourth and last core topic section.
3. Start with the lesson named "Steerability". Every core topic section in this course pairs a lesson on the topic with a "Try It Out" lesson, and the topic lesson is listed first.
4. Continue to "Try It Out: Steerability". The course labels it lesson 11 of 13 and gives its length as 5 minutes.
5. Select the next lesson, "When Properties Collide". It opens the closing section, which is called "Putting it all together and next steps".
6. Finish that section with its second lesson, "Next Steps".

The same route works for the other core topics. Someone looking for Working Memory will find "Working Memory" followed by "Try It Out: Working Memory", and Next Token Prediction and Knowledge have matching pairs. What sets "Try It Out: Steerability" apart is its position: it is the last "Try It Out" lesson in the course, and only the two lessons of the closing section come after it.